The cold-start-interview skill in Legal Builder Hub, a Claude marketplace plugin for community legal skills, is a practice-profile interview. It asks the user what kind of lawyer they are, then recommends and installs a starter pack of community legal skills. Its description in the plugin listing presents it as the entry point, stating: "This IS the cold start for the whole ecosystem".